**Recording the account alongside a saved conversation**

Noting which account generated a conversation is useful for any system that stores Messages API history and sends it again later. With that record, each conversation can go back through its original account. The need comes from how Claude Haiku 5.5 thinking blocks, the blocks holding the model's reasoning, behave: they are valid for the producing account or an account linked to it, and for no other.